**Looking up an artifact version without its text in the Claude API**

Sometimes a program needs to know what an artifact version is, with details such as its title, type and size, but has no use for the content itself. The Claude API covers this case with a metadata-only compliance request that describes one version and omits the body. That operation is named Get artifact metadata, and it is an HTTP GET on the path `/v1/compliance/apps/artifacts/{artifact_version_id}`.